The `<response>` format in Anthropic's IT support prompt pairs Claude's answer with the knowledge base entry behind it. A prompt that already supplies entries adds this template:

```text
<response>
  <kb_entry>Knowledge base entry used</kb_entry>
  <answer>Your response</answer>
</response>
```

In the published sample reply, a question about reaching internal resources from home produced `<kb_entry>2: Connect to VPN</kb_entry>`, which is the entry's ID followed by its title. The `<answer>` then walked through that entry's steps: installing GlobalProtect, entering the VPN address and logging in with Active Directory credentials.